**Claude Science: Purpose and Audience**

Claude Science is Anthropic's agentic research app for the digital workflows at the core of scientific progress. It supports a researcher from planning the work, through running the analysis, to explaining the results, and all of this happens through natural language with Claude. Anthropic calls it an "AI daily driver" that takes the toil out of science so researchers spend their time on the work only they can do.

The app covers six workflow archetypes, meaning the recurring kinds of work that fill a biologist's day:

1. Literature review
2. Experiment planning
3. Data management
4. Data analysis
5. Figure generation
6. Scientific writing

Its starting thesis concerns what lies between these activities. Database schemas, format conversions, and package interop sit between a question and its answer, and Claude Science sets out to remove that toil. The design decisions and the interpretation remain with the scientist.

Computational and dry-lab biologists are the users for whom the product is built first. Anthropic's early-access program found that wet-lab scientists and principal investigators (PIs) adopt it close behind them. Anthropic explains this with a parallel: the app extends their computational reach the same way Claude Code did for non-engineers.

Biology dominates the starter catalog, although the product is not limited to that field. The core of Claude Science extends to chemistry, neuroscience, and machine learning (ML) research.